Randall Hunt, Chief Technology Officer at the AWS consultancy Caylent, summed up the company's use of Anthropic's products as "Caylent runs on Claude." He said Caylent had deployed Claude Enterprise company-wide, made Claude Code its engineers' primary development tooling, and instrumented Claude Tag in several workstreams across departments. Its global context management and autonomous backlog development systems were built entirely on Claude models. Hunt added that Caylent puts the same patterns to work for customers through Caylent Accelerate and ACE, its Anthropic consulting division.